**Questions and answers on Claude Code's `claude_code.api_request` event**

Claude Code logs this OpenTelemetry event for API responses.

**Can spending be traced to a skill, plugin, agent or MCP tool?**
Yes. The attribution attributes are `agent.name`, `skill.name`, `plugin.name`, `marketplace.name`, `mcp_server.name` and `mcp_tool.name`. If a mod that comes from neither the official marketplace nor the built-in bundle calls `$.model`, `marketplace.name` is present too, but it reads `"third-party"` until `OTEL_LOG_TOOL_DETAILS=1` is set.

**Which part of Claude Code sent a request?**
Check `query_source`. Examples include `"repl_main_thread"`, `"compact"` and, for a subagent the user defined, `"agent:custom"`.

**How are fast mode and effort recorded?**
`speed` shows `"fast"` when fast mode was active and `"normal"` when it wasn't. `effort` takes `"low"`, `"medium"`, `"high"`, `"xhigh"` or `"max"`. No `effort` attribute appears if Claude Code sent no level, which happens for instance on a model without effort support.

**Does `input_tokens` include cached tokens?**
No. Tokens read from the prompt cache are counted in `cache_read_tokens`, and tokens written to it in `cache_creation_tokens`. Generated tokens go in `output_tokens`.

**Is there a breakdown of cache writes by lifetime?**
From v2.1.300, `cache_creation_5m_tokens` counts writes with a five-minute lifetime and `cache_creation_1h_tokens` counts those with a one-hour lifetime. They rely on what the API response reports. If it reports nothing, both show `0`, even with a positive `cache_creation_tokens`.

**Is `ttft_ms` really the time to the first token?**
Not quite. Available on v2.1.268 or later, it measures milliseconds from the request's start to the arrival of the response stream's first event, which comes ahead of the first token.